Deciding who can use an organization-owned plugin, whether across a full Claude Enterprise organization or within one group, is done in the Plugins API with `POST /v1/organizations/plugins/{plugin_id}/installation_settings/{target}`. Taking either kind of setting away uses `DELETE /v1/organizations/plugins/{plugin_id}/installation_settings/{target}`. To see the access currently configured, call `GET /v1/organizations/plugins/{plugin_id}/installation_settings`. Together these three endpoints make up the installation settings resource.